A newly promoted team lead has four reps working in Close and has never hooked their systems up to Claude. She wants to know where to begin and how she will see that the connections are in place.

The starting point in the Zapier for Sales plugin, listed on the Claude marketplace, is the `sales-setup` component. It sets up Zapier for a single sales rep or for a team on Follow Up Boss, Salesforce, HubSpot, Pipedrive or Close. The work comes in two stages. First, it connects three things: the CRM (customer relationship management system), the phone and the calendar. Then it shows today's leads or bookings. For her team, Close is the CRM to be connected, and setup ends with the day's leads or bookings on display.